Marisol, a paralegal who automates contract summaries for her firm, has edited a skill's instructions and added a template file. Her first instinct is to paste the file contents into a JSON request body, and her files are scattered across two folders on her laptop.

The Claude API's Create Skill Version endpoint (`POST /v1/skills/{skill_id}/versions`) expects something different. Its body is `multipart/form-data`, and the parameter `files[]` holds an array of files to upload. Two rules apply: every file must sit in the same top-level directory, and that directory must have a SKILL.md file at its root. Marisol gathers everything into one folder with SKILL.md directly inside it. In curl, the content type and a file field look like this:

```bash
-H 'Content-Type: multipart/form-data' \
-F 'files[]=@/path/to/file'
```